`OfType<BetaManagedAgentsTextBlock>()` picks the text blocks out of a `BetaManagedAgentsAgentMessageEvent` in a C# loop for Claude Managed Agents (beta), after `Select(b => b.Value)` unwraps each item of `message.Content`. The neighboring case, `BetaManagedAgentsSessionErrorEvent`, logs `error.Error.Type.Raw()` and stays in the loop. Should the session give up, an idle or terminated event will follow.

```csharp
switch (e.Value)
{
    case BetaManagedAgentsAgentMessageEvent message:
        foreach (var text in message.Content.Select(b => b.Value).OfType<BetaManagedAgentsTextBlock>())
            Console.WriteLine(text.Text);
        break;
    case BetaManagedAgentsSessionErrorEvent error:
        Console.Error.WriteLine($"Session error: {error.Error.Type.Raw()}");
        break;
}
```